While building an inventory page for a game studio's plugins, a developer notices that some versions carry a check result and others show `content_scan: null`. She wonders whether the empty ones signal a bug.

They don't. Content scanning is an organization setting in claude.ai for Claude Enterprise organizations. When it is on, newly stored plugin versions are scanned, though claude.ai exempts some, and the Plugins API reports the result in `content_scan`. A version that was not scanned has `content_scan: null`, for example because it was stored before scanning was turned on. Her page should label these versions as unscanned and can read each one with `GET /v1/organizations/plugins/{plugin_id}/versions/{version}`.

Scanning is not offered to organizations that use customer-managed encryption keys or zero data retention.